A busy production manager has ten seconds to learn whether this morning's run refreshed the dashboard. In the Claude for Manufacturing plugin the answer is at the end of the run output, which closes with a dashboard line.

That line takes one of three forms. *Updated* with the URL reports an existing dashboard that this run published. *Created* with the URL reports a new dashboard. Otherwise the line is the fallback sentence, for example: *"The dashboard was not updated: the artifact tools are not available in this session. Here is today's page; save it over yesterday's."* A skill says "updated" only when the publish call returned a URL in that same run. On the Quality Register, the plugin's dashboard of nonconformances, a sensitivity line follows the dashboard line.